**Q: Am I right that the Common Room compose-outreach skill asks for a single approval before enrolling, and that it's only meant for small batches?**

A: Yes on both points. One approval from the seller covers the contacts, the sequence, the sender and the final message snippets. The skill then has Claude call `commonroom_enroll_in_sequence` with `contactIds` and the edited messages, and say that this sends real outreach on the sequence's schedule. On batch size, the line is 10: for more than 10 contacts, or when you give a filter instead of names, compose-outreach hands off to the contact-actions skill.